**Shape of browser tool-use blocks**

`BrowserReadNetworkToolUseBlock`, `BrowserReadPageToolUseBlock`, `BrowserRightClickToolUseBlock` and `BrowserScreenshotToolUseBlock` are tool-use blocks in the Claude Messages API that share one shape. Each has `type: "tool_use"`, an `id` string matching `^[a-zA-Z0-9_-]+$`, a `caller`, and `toolset_name: "browser"`. They differ in the tool-specific `input` and in `name`, which is `"read_network"`, `"read_page"`, `"right_click"` or `"screenshot"` respectively.

```
BrowserReadPageToolUseBlock
  type: "tool_use"
  id: string
  caller: ToolUseCaller
  input: BrowserReadPageInput
  name: "read_page"
  toolset_name: "browser"
```